An organization that already runs Inference hooks prompt checks doesn't configure a second endpoint or signing secret to screen claude.ai uploads, because the same ones are used. Its shadow mode, rollout percentage and **Limit by role** controls extend to upload screening as well, and the existing **Failure handling** setting decides the outcome whenever the AI security server gives no verdict on a file. The upload screening that inherits all of this is the file check, in beta for Claude Enterprise.